The Claude Opus 4.8 system card is an Anthropic document that covers two subjects: the safety evaluations of Claude Opus 4.8 and the deployment decisions made for it. Its address is https://www.anthropic.com/claude-opus-4-8-system-card, on Anthropic's main website. The model it describes is the legacy Opus model that the Claude API identifies as `claude-opus-4-8`.